**Q: My event handler for the Claude Platform's beta Bedrock API only looks for `agent.tool_result`, since built-in tool results always come as that type. That's enough, isn't it?**

No. In the beta Bedrock API, the result of a built-in tool call can be a `user.tool_result` event or an `agent.tool_result` event, so your handler needs to cover both types. This applies to all four endpoints that return events, whether they list or stream, and whether they cover a whole session or one session thread:

```
GET /anthropic/v1/sessions/{session_id}/events
GET /anthropic/v1/sessions/{session_id}/events/stream
GET /anthropic/v1/sessions/{session_id}/threads/{thread_id}/events
GET /anthropic/v1/sessions/{session_id}/threads/{thread_id}/stream
```

A handler that matches just one of the two types can miss built-in tool results.